**Q: What happens in Claude for M365 if Office crashes while Claude is in the middle of running a tool?**

The add-in notices later. Claude for M365 keeps crash-detection records in an on-device store named `claude-office-inflight`, with one record for each pane that is running a tool call, and it normally deletes the record when the call ends.

When a Claude for M365 add-in that uses the same store next opens and finds a record from a call that began more than 10 minutes earlier, the usual cause is that Office or the add-in closed during the call. The add-in then does three things with that record: it sends a usage event for it, counts it in a metric, and deletes it.